A 400 error on a request that continues a paused server tool turn in the Claude API can result from a missing resumption token. The token matters under one condition: the request has a particular beta feature turned on, and in that case a response that stopped with `pause_turn` is picked up using the token belonging to it. The beta feature in question is Resumable Messages.